**Benefits of environment inspection**

Environment inspection, the practice of having Claude observe the results of its actions, pays off in several ways when built into an agent. Inspection steps help Claude catch errors early and ensure that the final output meets expectations. The agent as a whole becomes more reliable and self-correcting, and it can handle unexpected results gracefully. Examples of such steps include reading a file before editing it and extracting screenshots from a generated video to confirm visual quality.